**Claude picked the wrong one of my tools**

An application using tool use on the Claude API offers several tools, and Claude responds by calling one that the developer did not intend. This symptom usually traces back to ambiguity in how the tools are explained. Saying what each tool does is not enough: the text should also state the circumstances in which that tool is the right choice. The part to rewrite is the tool description, made sharper so that the tools differ by when they apply.